**The quarterly review rewritten from memory**

Every earnings season, Hana rebuilds her software peer comparison by trying to recall how she phrased the request to Claude last time. Some quarters she forgets a metric or changes the period.

For recurring financial analyses with Claude, save prompt templates that worked and establish a consistent prompt structure to reuse. Hana can keep a successful prompt such as this one:

```
Retrieve the last 8 quarters of revenue and EBITDA margin for these 5 software companies: CRM, NOW, WDAY, TEAM, and ZM
```

A reusable structure can hold the elements that a good financial prompt includes: company tickers, exact metric names, a specific time period and the desired output format. Next quarter she pastes the saved template and changes only what needs changing.